Telling Claude Sonnet 5.5 in the system prompt to think less is an unreliable way to shorten its thinking. Developers who want less thinking should instead choose a lower level of effort, the setting that mainly determines how much the model thinks. There is a tradeoff for agents: brief thinking, along with the chance that a change goes unverified, is how Claude Sonnet 5.5 behaves at `low` effort.